In a marketplace's refund desk, a supervisor clicks approve and the C# service issues the refund immediately after posting the approval to the agent session. The developer wonders whether posting it is proof enough that it took effect.

Posting isn't enough: in Claude Managed Agents (beta), a queued confirmation can still be dropped. A custom tool call (one your client executes) that needed approval should run only after the server echoes a `BetaManagedAgentsUserToolConfirmationEvent` with `ProcessedAt != null` and `Result == "allow"`. Keep allowed calls in a dictionary keyed by call ID, and remove each by `echo.ToolUseID` before running it.

```csharp
Dictionary<string, BetaManagedAgentsAgentCustomToolUseEvent> approved = [];

// After approving a call, before sending the confirmation:
approved[call.ID] = call;

// For each stream event e:
if (e.Value is BetaManagedAgentsUserToolConfirmationEvent echo && echo.ProcessedAt != null)
    if (approved.Remove(echo.ToolUseID, out var confirmed) && echo.Result == "allow")
        await Run(confirmed);
```

`Run` is your helper that executes the refund tool and sends its result to the session.